Uploading files to Zoom Events does not call for a separate OAuth scope per upload method. Whether an app uploads an events file, uploads events multipart files, or initiates and completes a multipart upload, the listed permission is identical. The partner-built Zoom plugin for Claude, found in the anthropics/knowledge-work-plugins repository, records this in its Granular OAuth Scopes reference. For each of the three file endpoints it gives `zoom_events:write:file_upload` together with its admin form, `zoom_events:write:file_upload:admin`.